# Design note: log collection for Claude Code self-hosted runners

This note covers logging for runners, the processes that host Claude Code cloud sessions in a self-hosted environment. Self-hosted environments are in public beta on Team and Enterprise plans.

**Two streams, plain text.** After logging is initialized, the lifecycle log goes to stdout, `[runner:fatal]` lines included, and debug output goes to stderr. Neither is JSON, so the pipeline must parse plain-text lines. Base directory failures print to stderr before logging is initialized. A collector that watches stdout alone would miss them.

**Decision.** Capture both streams, either with `--log-file` or with the platform's log collection. We choose `--log-file` for two reasons. It lets `self-hosted-runner doctor` tail the output, and it holds lines that a slow reader loses.

**Slow readers.** A `[runner:log]` line ending `was paused or too slow` names a stream, stdout or stderr, that wasn't being read. Until reading resumed, the runner kept only that stream's newest 256 KiB of lines and discarded the rest. The discarded lines can be found in the `--log-file` file. The runner kept running, so alerts on this line should not trigger a restart.

**Vanished readers.** `Nobody can read this process's stdout anymore` means whatever consumed stdout is gone. The runner keeps running but writes nothing more to stdout for the rest of that run. While stderr remains open, this line and later status lines move there. Alerts on `[runner:fatal]` therefore need to watch stderr as well.

**Per-session logs.** Every session's child process writes a separate debug log. When a session fails, its log tail appears beside the session in claude.ai/code. The runner also keeps the failed session's log on disk and prints the path in the runner log, unless it was started with `--remove-session-state`.